Someone who keeps events and tasks in Fantastical for Mac and wants Claude to handle them can find a plugin for this in the Claude marketplace. With it, Claude can read those events and tasks, add new items, and remove existing ones. Changes to items are also possible, and the marketplace listing qualifies these as "basic edits." The plugin goes by the name Fantastical, and its page is claude.com/marketplace/plugins/fantastical.